Halfway through restricting an AWS KMS key, a backend developer for a museum audio-guide app gets stuck: the policy needs a value that identifies the workspace serving tour scripts, and she doesn't know where to look it up in the browser.

The value is the workspace's compartment ID, the identifier that an AWS KMS key policy lists to let a Claude workspace use a customer-managed encryption key (CMEK). In the Claude Console she can find it this way:

1. Open the Data retention page at https://platform.claude.com/data-controls/retention.
2. Select the workspace from the dropdown menu at the top.
3. Copy the **Compartment ID** shown under **Encryption key**.

If other workspaces share the key, she repeats the steps with each one selected, since the policy needs every such workspace's ID. The ID goes into the policy before the key is attached to that workspace.